**When a new response style takes effect in Claude Code**

The very next message you send is the point at which Claude begins following a style chosen partway through a Claude Code session, provided the version is v2.1.251 or later. On earlier releases, the selection did not apply until `/clear` had been run or a fresh session had been started. If responses look unchanged after a switch on an older install, that earlier behavior explains it. This timing concerns output styles, the session-wide instructions selected with `/output-style`, a menu, or the `outputStyle` setting.